A systems administrator at a publishing house hears from a colleague that the security controls for Claude in Word and Outlook can now be reviewed by admins. He has admin rights on the company's Claude Enterprise account but doesn't know which menu to open.

The path is Organization settings > Security posture. That is where Claude Enterprise admins see the controls for Claude for Microsoft 365, meaning Claude in Excel, Word, PowerPoint, and Outlook. Those controls appear there because the security center in Claude Enterprise began covering Claude for Microsoft 365, as Anthropic announced in its changelog on December 16, 2026. The security center compares an organization's Claude settings with Anthropic's recommended configuration, and he can review the Office controls alongside the publisher's other Claude settings.